**The `type` field in Managed Agents multiagent updates**

Every object sent in an update to a `multiagent_20261001` block in Claude Managed Agents (beta) needs its `type`. When the update keeps the block's type but sends a setting, such as `workflows` or `advisor`, with a different `type` than the stored one, the new setting replaces the old, and fields left out of it take their defaults. An enabled `advisor` also needs its `model`. Amazon Bedrock has neither this block type nor advisor models.

```json
{
  "multiagent": {
    "type": "multiagent_20261001",
    "advisor": { "type": "enabled", "model": "claude-opus-5-6" }
  }
}
```